Two engineers at a packaging plant ask for a diagnosis of the same breakdown, using the same maintenance export. They expect the same past jobs to be quoted both times and want to know what would ensure that.

In Anthropic's Claude for Manufacturing plugin, the breakdown-diagnosis skill requires a template check every time, before any close-out note (a technician's free-text note on a work order) is cited. Claude is to group every note in the history by its exact text, then count the distinct assets and the distinct makes and models each group appears on. The grouped result goes in the figures block, defined in the plugin's shared `computed-figures.md`. According to the skill, skipping the check is how two runs on the same data cite two different sets of work orders; with it, the cited set is a function of the data.